Before approving a new tool for her department, a general counsel asks what it keeps on file and whether the early answers lock anything in. For the `legal-builder-hub` plugin in anthropics/claude-for-legal, the cold-start-interview skill has Claude explain this during orientation, once the user has picked quick or full setup.

The plugin maintains three things. The first is a practice profile covering trusted sources, update preferences and deployment context. The second is `allowlist.yaml`, which gates installs of community skills. The third is an install log.

Setup learns the practice profile and update preferences and writes them into a plain-text file, stored at `~/.claude/plugins/config/claude-for-legal/legal-builder-hub/CLAUDE.md`, that the plugin reads from every time. Her answers are not final, since everything can be changed later.